Moving Claude Code from a rejected API key to a claude.ai subscription starts with taking away whatever supplies the key. For the `ANTHROPIC_API_KEY` variable, that means unsetting it in the open shell, deleting it from the shell profile or `.env` file, and starting `claude` again. For `apiKeyHelper`, it means deleting the setting from `settings.json`. Next comes `/login` with the claude.ai account, then `/status` to check that the subscription, not an API key, is in use. These steps resolve the error "Your organization has disabled API key authentication", shown by v2.1.169 or later.